A lead estimator wants a newly hired colleague to see how the plant is described for quoting, and asks whether passing that description along also passes along the rate figures. In the Claude for Manufacturing plugin (a reference implementation in anthropics/claude-plugins-official, not actively maintained), the two are kept apart. The `Plant setup: <company>` page holds the `## Plant context` block and contains no rate values, so it can be shared with teammates. The script enforces the split: the `render` command of `plant_setup.py` refuses a rate value in the setup file. Rates live on the separate `Plant rates: <company>` page, in the `## Plant rates` block, which records each rate's value, its state, who gave it and when. That page's readable view shows states only, and the page stays private. The estimator shares the setup page and keeps the rates page.